Fallback credit on Claude Platform removes the cost of a cold prompt cache after a refusal retry. When your code sends a request that returned `stop_reason: "refusal"` to a different model, the cache starts cold and the prompt is written to the second model's cache. Redeeming fallback credit avoids paying for that write. The option exists only on models that return a token to redeem.